**Allowing MCP servers on specific or arbitrary ports**

Our devs run MCP servers on localhost with all sorts of ports, and production has one on 8443. How do I express ports in Claude Code's allowlist? And does a wildcard scheme open every port?

Put the port, or a `*` in its place, into the `serverUrl` pattern in `allowedMcpServers`:

- `https://mcp.example.com:8443/*` allows all paths on that domain, on port 8443 and no other.
- `https://mcp.example.com:*/*` allows that domain on any port, including 443.
- `http://localhost:*/*` allows any port on localhost, which suits your developers.

A wildcard scheme doesn't open the ports. With `*://mcp.example.com/*`, Claude Code accepts any scheme to that domain, but each scheme is confined to its default port, such as 443 for `https` and 80 for `http`.